A site reliability engineer gets paged overnight because the failure rate of a writing assistant jumped. His alert counts every agent span that isn't `OK` as a failure. The logs show that users were pressing the app's stop button or sending corrections mid-task.

The assistant runs on Managed Agents, where the Claude API emits an `anthropic.session.turn` OpenTelemetry span for each turn, the agent's work on a session thread for one trigger. A span's status has three possible values: `OK` means the step completed, `ERROR` means it failed, and unset means it stopped without completing or failing.

A turn's status is unset when a `user.interrupt` event ends the turn, or when a new message ends it before the agent gives its final response. He changes the alert to count only `ERROR` and charts the unset turns separately.